**Is Zero Data Retention on by default for Claude Platform on AWS?**

No. Zero Data Retention (ZDR) is opt-in on Claude Platform on AWS. The policy matches the first-party Claude API: you request ZDR through your Anthropic account representative, who can enable it for your organization.

If you are moving production workloads from Amazon Bedrock and they rely on data-retention guarantees, check two things before the cutover. First, confirm that ZDR is actually enabled for your organization. Second, confirm that it applies to the models you call, because an arrangement might not cover all of them. Covered Models, which include Claude Opus 5.6, require 30-day data retention unless your organization qualifies to use them under ZDR.